`programs.efs.features` is a map in a Claude API user profile listing Enterprise Frontier Safeguards features: `data_retention_exemption` (use of models that normally require data retention, without the data being retained), `cmek` (customer-managed encryption keys) and `storage` (customer-owned storage). Every feature the caller's organization may read has a key, approved or not, and a missing key does not mean the feature is inactive. Ignore unrecognized keys, since Anthropic may add features. Lists show `efs` as `null`, and `programs` is absent under `user-profiles-2026-09-04` and earlier beta headers.